On a construction firm's eval, Claude turns site photos into a Word progress report. The reviewer notices that the report never previews, and that the 6 MB drone photos show up only as links while smaller pictures are visible.

Two separate rules of the claude-api skill's full eval viewer explain this. The first concerns type: the viewer previews `image`, `svg`, `html`, `pdf`, `json` and `text` attachments, and anything else, the `file` kind such as docx or pptx, becomes a download chip. The second concerns size: attachment paths under about 2 MB are inlined into `report.html`, and larger ones stay as download links.

Nothing in the runner is broken. The Word report is read by downloading it from its chip, and the drone photos through their links. The lite report differs, since it renders no artifacts of any type or size.